Checking a ZAK or OBF token's format and expiry is the recommended step when the Zoom Meeting SDK for Web fails to validate a token. (A join carries these tokens in its `zak` or `obfToken` parameter.) Two codes signal this failure: `3265` TOKEN_ERROR and the alternate `3623` TOKEN_ERROR_ALT. Insufficient permissions are a separate problem, resolved by verifying the account's permissions and scopes, and reported as `3713` NO_PERMISSION. The guidance is from the error-code reference in the Zoom plugin, a Claude plugin for Zoom integrations.